Routers and fallbacks, the parts of an application that pass a conversation from one model to another, get their own review when adopting Claude Fable 5.2. The review confirms which switches preserve Claude Fable 5.2's reasoning and which lose it, since most models can't read its thinking blocks. A fallback here may be the SDK middleware, a custom retry after a refusal, or server-side fallback, which is in beta on the Claude API and Claude Models on Google Cloud (Anthropic managed).